# Camera Control Callbacks in the Zoom Meeting SDK

Remote camera control in the Zoom Meeting SDK depends on permission. According to the Windows guide in the partner-built Zoom plugin, `IMeetingCameraHelper` operates the PTZ (Pan-Tilt-Zoom) cameras of remote participants only when they have granted it. An app whose `CanControlCamera()` check returns false calls `RequestControlRemoteCamera()` and then waits for a callback before moving the camera.

Two callbacks on the event interface `IMeetingVideoCtrlEvent` carry the permission messages, and they point in opposite directions. `onCameraControlRequestReceived` concerns the app's own camera. Its type `CameraControlRequestType_RequestControl` means that someone wants control, and the app replies through the `ICameraControlRequestHandler` pointer with `Approve()` or `Decline()`. The type `CameraControlRequestType_GiveUpControl` means that the user has let go of the local camera.

The second callback, `onCameraControlRequestResult`, concerns requests that the app itself sent. It reports one of three results: approved, declined or revoked. Approval means that the remote camera can now be controlled.

```cpp
class MyCameraEventHandler : public IMeetingVideoCtrlEvent {
public:
    void onCameraControlRequestReceived(
        unsigned int userId,
        CameraControlRequestType requestType,
        ICameraControlRequestHandler* pHandler) override
    {
        if (requestType == CameraControlRequestType_RequestControl) {
            pHandler->Approve();  // or pHandler->Decline();
        } else if (requestType == CameraControlRequestType_GiveUpControl) {
            // User released control of our camera
        }
    }

    void onCameraControlRequestResult(
        unsigned int userId,
        CameraControlRequestResult result) override
    {
        switch (result) {
            case CameraControlRequestResult_Approve:
                // Approved - can now control camera
                break;
            case CameraControlRequestResult_Decline:
                // Request was declined
                break;
            case CameraControlRequestResult_Revoke:
                // Control was revoked
                break;
        }
    }

    // ... other callback implementations
};
```

Both callbacks begin with an `unsigned int userId` parameter, and only the incoming-request callback supplies a handler object.